**Q: Our lab runs everything from flow cytometry to NMR. How many instrument techniques does ASM actually cover, and where are the schemas?**

According to the schema overview in the instrument-data-to-allotrope skill of Anthropic's bio-research plugin, the official Allotrope Simple Model (ASM) repository includes 65 technique schemas. Both of your examples are there, as `flow-cytometry` and `nmr`. Others on the list include `absorbance`, `cell-counting`, `gc-ms`, `lc-ms`, `liquid-chromatography`, `mass-spectrometry`, `pcr`, `plate-reader`, `raman`, `spectrophotometry` and `x-ray-powder-diffraction`. The schemas are hosted on GitLab at https://gitlab.com/allotrope-public/asm/-/tree/main/json-schemas/adm.